**Q: Experienced MCP server dev here. I assumed either side could send `notifications/cancelled` whenever it wanted to drop a request. Can my server do that?**

Not under the Model Context Protocol (MCP) version 2026-07-28. There, `notifications/cancelled` is the client's way of cancelling a request it previously issued, and the server gets one narrow use. On the stdio transport, the server also sends it, solely to terminate a `subscriptions/listen` stream. In that case the notification references the ID of the `subscriptions/listen` request that opened the stream.

Servers MUST NOT use `notifications/cancelled` to cancel any other request. If your server emits it for anything besides ending a `subscriptions/listen` stream on stdio, remove that code path.